`file_upload` has four prerequisites in the browser toolset, a beta class in Anthropic's Python and TypeScript SDKs. Your driver class must implement the member, `configs` must enable it, a `confirm` approval callable must be passed, and a file policy must be set.

```python
from anthropic.tools.browser import BetaLocalFilePolicy

# MyBrowser implements file_upload; make_confirm() and url_policy are your own
browser = MyBrowser(
    backend,
    configs={"file_upload": {"enabled": True}},
    confirm=make_confirm(),
    url_policy=url_policy,
    file_policy=BetaLocalFilePolicy(
        upload_roots=["/task/uploads"],
        download_dir="/task/downloads",
        expose_download_paths=False,
    ),
)
```

`BetaLocalFilePolicy` protects only a browser that shares a filesystem with the process running the SDK.